"The tool names are identical, so why does it say tools changed?" asks the developer of a weather-briefing bot for sailors. The forecast tool's description ends with today's date, filled in from a template, and chats that cross midnight lose their reasoning.

The Claude API's prefix check for preserved thinking verifies that the conversation before a replayed `thinking` block is unchanged, and tool text counts. Matching names with different description or schema text is `tool_schema_changed`, kind `tools_changed`. A date does it, and so does a refreshed token, a live listing or a version string. The `prefix_diff.py` script points at the spot with `tools: X description changed at char N`.

The fix is to freeze each tool's text for the life of the conversation. The bot stores the definitions as it sent them on the first request and replays that stored copy instead of running the template again.